**Flagged requests and fast mode billing in Claude Code**

A flagged request can lead Claude Code to move a session off Opus 5.6 and onto a model that supports fast mode, for example Opus 5, whose fast mode is in research preview. On the Anthropic API and subscription plans, Opus 5.6 runs at standard speed even with fast mode toggled on. After such a move, a session that still has fast mode on can have its later turns charged at fast mode pricing, which is higher per token.